# Decision guide: what has to change when a Claude Code marketplace won't add?

A marketplace is a catalog of Claude Code plugins. When adding or updating one fails, the fix can belong to an admin, to your GitHub account, to your SSH setup or to your Claude Code version. The error tells you which.

| What you see | What it means | Where to act |
|---|---|---|
| A policy error on a GitHub Enterprise Server (GHES) URL | Your organization restricted marketplace sources. | An admin adds a `hostPattern` for the host. |
| A GitHub access error when adding a GHES marketplace from claude.ai | Your own GitHub Enterprise account isn't connected yet. | Your account connection. |
| `Fetching the marketplace from GitHub failed on both attempts` | The full output lists an `SSH` error and an `HTTPS` error. | The SSH error if your GitHub account has an SSH key added, otherwise the HTTPS error. |
| `SSH host key has changed` | The git host's key changed. | The `ssh-keygen -R <host>` hint in the message. |
| `Git clone timed out after 120s` on a repository with large submodules | Versions before v2.1.295 fetch every submodule. | Update Claude Code. |

The two GHES rows are easy to confuse. The policy error concerns an organization restriction and needs an admin, while the claude.ai access error concerns your own account.

A changed key also differs from an unknown host. A host you have never connected to produces `SSH host key is not in your known_hosts file` with a `ssh -T git@<host>` hint.

On the submodule row, v2.1.295 and later fetches only the submodules that hold plugin files. Earlier versions can spend the full 120 seconds on submodules alone.